**Reading a 400 response from a batch cancellation**

An HTTP 400 from an attempt to cancel a Message Batch in the Claude API can't be identified by status alone, since two listed error codes share it. To tell them apart, read `error.details.error_code` in the response body. For the beta Cancel a Message Batch endpoint, the values named for that field are `organization_on_hold` and `claude_code_key_creator_not_member`. Error handling should also allow for the general HTTP errors, because every Claude API method can return those too.